**Behavioral instructions for dedicated-tool activation of Agent Skills**

The dedicated-tool version of the Agent Skills behavioral instructions, the short text beside the catalog of available skills, is for agents that register an activation tool. It tells the model to call that tool with a skill's name, and so load the full instructions, whenever a task matches the skill's description. With `activate_skill` as the example tool name, it reads:

```
The following skills provide specialized instructions for specific tasks.
When a task matches a skill's description, call the activate_skill tool
with the skill's name to load its full instructions.
```